**My first EFS call on Google Cloud returned a normal reply. Okay to route real customers now?**

One check remains. With Enterprise Frontier Safeguards (EFS, in beta) on Claude Models on Google Cloud (Google managed), retained prompts and responses are stored in a Cloud Storage bucket in your own project, and the first request should be a test that you trace to that bucket. List the `slab/` folder of the bucket for the region you called, here the `us` one:

```bash
gcloud storage ls --long --recursive gs://YOUR_BUCKET_US/slab/
```

A new file should show up within a few minutes of the test request. Send real traffic once you have seen it.